The MCP Registry Working Group is the Model Context Protocol (MCP) community group whose mission is to build and maintain the official MCP Registry. That registry is an open catalog of publicly available MCP servers, paired with an API. It serves three audiences: MCP clients, sub-registries that pass server metadata further along, and end users. The aim is for all three to discover servers, evaluate them, and install them with confidence.